**Checklist says "edit agent config, close ticket." Is anything missing?**

*Our incident template for self-hosted Claude Managed Agents ends once the flagged agent's configuration has been corrected. A reviewer thinks that's too early but can't say why.*

Your reviewer is right. When risk detection flags an agent and you change its configuration, the sessions that already exist are unaffected: each one still holds the tools it had when it started. Add a step after the edit that covers every one of the agent's sessions, with two possible outcomes per session. Either update that session's tools, or archive it. Put a caution beside the second option, because an archive is permanent and the archived session can lose its files.